Netlify Enterprise integrates with GitHub, GitLab, major CMS (content management system), commerce and data platforms, and the Netlify MCP (Model Context Protocol) server, according to its Claude Marketplace listing. The listing says these connections let Claude build, deploy and manage sites inside the workflows that a team already has.